**New to this space. When Zencoder built its enterprise coding product on Claude, which parts came from Zencoder and which came from Claude?**

Zencoder supplied the developer-facing side: its user experience across multiple IDEs (integrated development environments, the editors developers code in), specifically VSCode and the JetBrains suite, plus its 100+ integrations. Claude supplied the agentic core and the Opus 4.1 inference capabilities. According to Anthropic's case study, Zencoder decided to create an enterprise AI coding solution that combined these pieces, and the Claude Agent SDK helped it bring them together in a single platform.